Some MCP clients can't keep a connection open but do have an `https` endpoint that a remote server can reach. Such a client can register the endpoint as a callback URL and receive events as signed POST requests, under a renewable TTL (time to live). The MCP Events extension (Beta) calls this delivery mode webhook, and the client sets it up with `events/subscribe`.